# How to Look Up a Zoom Phone Endpoint with the Zoom Plugin

These steps use the Phone reference in the Zoom plugin, a partner-built Claude plugin in the anthropics/knowledge-work-plugins repository on GitHub.

**1. Open the inventory.** The file is `skills/rest-api/references/phone.md`, part of the plugin's rest-api skill. It presents itself as the authoritative inventory of Phone endpoints, mirroring Zoom's official API Hub OpenAPI document for the product.

**2. Find the method and path.** Endpoints are tabulated by tag, with a method, path, summary and operation ID in each row. The methods and paths are generated from the API Hub `paths` object, and the canonical OpenAPI JSON is published at https://developers.zoom.us/api-hub/phone/methods/endpoints.json.

**3. Build the URL.** Put the base URL, `https://api.zoom.us/v2`, in front of the path. Listing an account's Zoom Phone settings, for example, becomes:

```
GET https://api.zoom.us/v2/phone/account_settings
```

**4. Confirm the scopes before implementing.** Scope names are defined separately for each operation and are frequently granular. The reference directs developers to the API Hub page for the specific operation to learn its exact scopes.

**5. Consult the examples for orchestration only.** The rest-api skill's `examples/` folder shows orchestration patterns. It is not the canonical source of path names; endpoint discovery and inventory are the job of `phone.md`. A path seen in an example should be checked against the inventory before it goes into code.